**Anthropic Go SDK 2.0.0: just `go get`, or source edits too?**

**Answer:** Source edits too, and they come first. A new major version of a Go module has a new import path, so the upgrade that brings Claude API version `2026-10-21` has two steps.

1. Change every import of `github.com/anthropics/anthropic-sdk-go` so that it starts with `github.com/anthropics/anthropic-sdk-go/v2`. Subpackages count as well: `github.com/anthropics/anthropic-sdk-go/option` becomes `github.com/anthropics/anthropic-sdk-go/v2/option`.
2. Fetch the new module:

```bash
go get github.com/anthropics/anthropic-sdk-go/v2
```

Searching the repository for `anthropic-sdk-go` is a quick way to find every import that needs the prefix. Hold off for code that calls a Claude 4.6 or lower model on Amazon Bedrock, which should stay on its current SDK version.